The `amount` argument of the Python SDK method `client.beta.organization.spend_limits.increase_requests.approve` becomes the requester's new per-user spend limit. It is a string in minor units of the organization's billing currency, so `"75000"` is $750.00 for USD. Increase requests in the Spend Limits API hold no requested amount, which leaves the choice to the admin. The call needs a Claude Enterprise organization and an Enterprise Admin API key with `write:spend_limits`.

```python
import anthropic

client = anthropic.Anthropic()

increase_request = client.beta.organization.spend_limits.increase_requests.approve(
    "slir_01AbCdEfGhIjKlMnOpQrSt", amount="75000"
)

print(f"status: {increase_request.status}")
```